A technician at a sequencing core has finished processing a 10x run with Cell Ranger. A client lab now wants counts that separate newly made transcripts from mature ones, and the technician has only the Cell Ranger output folder and a gene annotation file. The veloVI workflow in the scvi-tools skill of Anthropic's bio-research plugin, from the knowledge-work-plugins repository, starts with exactly this step.

RNA velocity analysis needs unspliced counts (newly transcribed RNA with introns) and spliced counts (mature mRNA). The workflow generates both from BAM files by running velocyto on the Cell Ranger output:

```bash
velocyto run10x /path/to/cellranger_output /path/to/genes.gtf
```

The first argument points to the Cell Ranger output and the second to the GTF file of genes. The command produces a loom file, `velocyto.loom`, with spliced and unspliced layers, which the client can load for the later veloVI steps.